Two requests land on a platform engineer's desk: one developer wants Claude to work on a remote machine over SSH, and an analyst wants to install an add-on written in Python. The engineer runs Claude Desktop on third-party (3P) and needs to know whether either one adds outbound traffic.

Both optional features can add downloads from `downloads.claude.ai`. SSH remote sessions, the feature that the developer needs, download the remote-session components from that host. The analyst's add-on is a Python-based desktop extension, and the app can request programs that such extensions need, such as the `uv` package manager, from the same host.

The extension case has a condition: those requests happen unless `disableAutoUpdates` is `true`. The engineer should check that key and plan for `downloads.claude.ai` before turning on either feature. SSH remote sessions with the offline installer have separate guidance.